An IT administrator at a software consultancy scripts his organization's Claude setup in Java. For Claude Tag, he wants the script to make a new grouping of resources for each client team, change its name when a team is reorganized, and attach code that should be read but not changed.

These tasks map to Claude Tag Bundles, whose support in the Anthropic Java SDK grew over two releases. Version 3.22.0 (2026-12-14) added read-only repositories to Claude Tag Bundles. Version 3.27.0 (2026-12-22) added support for creating and renaming Claude Tag Bundles, along with support for their credentials and domains.

An SDK from 3.22.0 onward covers the read-only repositories, but his script also creates and renames Bundles, so it needs 3.27.0 or later.